Forty older PCs at a regional parks office won't have their firmware settings fixed until spring, yet the staff want Claude now. The IT lead assumed the whole rollout had to wait.

Claude Desktop for Claude for Government can go onto Windows devices that don't yet meet the virtualization requirements of Cowork, the agentic workspace in Claude Desktop. One step comes first: a tenant administrator or organization owner sets **Claude Desktop home** to **Chat only** under Product availability for the users of those devices. A directory group is one way to target them.

The IT lead gathers the parks staff into a group, has the setting applied, and then deploys. The setting follows each user to every computer they sign in on. In spring, once the PCs meet the requirements, **Claude Desktop home** should be reset.